At a ferry operator, the timetable agent runs on workers that the operations team launches with its own scripts. The team has enabled uploads and now expects attached schedules to show up inside the sandbox, but nothing arrives.

Self-hosted Claude Managed Agents can copy files into and out of sandboxes as part of the Files API, which is in preview, but whether it does so depends on how the sandboxes run:

- **Docker Compose:** copying starts as soon as the Files API is turned on.
- **Kubernetes:** the Files API isn't enough, and copying is turned on as a separate step, which includes setting `sandbox.files.enabled` to `true` in each environment's sandbox values file.
- **Workers that you start yourself:** these need another way to move data in and out.

The ferry team is in the third case, so it has to arrange its own way of getting schedules to the agent and results back.